`settings_still_on` is the `failureCode` value that Claude Code's `claude plugin uninstall` returns with `--json` when the uninstall stops because a settings file may still enable the plugin. The command exits 1 in this case, and the result carries:

```text
failureCode: "settings_still_on"
```

To finish the removal, repair or replace the settings file that the message names, or delete the plugin's entry from `enabledPlugins` in that file yourself, and then run the uninstall a second time.